`anthropic_federation_rule_workspace` is a resource in the Anthropic Terraform provider, which is installed from the Terraform Registry under the source address `anthropics/anthropic`. Its job is to enable a federation rule for one specific workspace: the configuration names the rule and names the workspace, and the resource represents that pairing. The provider is in public beta, and Anthropic warns that continued development may bring breaking changes that require updates to a configuration.

```terraform
resource "anthropic_federation_rule_workspace" "example_federation_rule_workspace" {
  federation_rule_id = anthropic_federation_rule.example_federation_rule.id
  workspace_id       = "wrkspc_01AbCdEfGhJkLmNpQrStUvWx"
}
```